"Still 12 yellows" is less useful to a deal lead than "2 new yellows, 3 resolved," where yellow is a severity label for a diligence finding. That comparison explains why a recurring brief should open with change: findings that are new, that moved up or down in severity, or that were resolved because consent was obtained or the issue was clarified away, along with movement in coverage. The instruction to lead with these deltas comes from deal-team-summary, a skill in the corporate-legal plugin of Anthropic's claude-for-legal repository.